**Are MCP and custom tools outside the permission system?**

*My understanding is that Claude Managed Agents can only gate Anthropic's own toolset, and anything I plug in is on me. Correct?*

That's narrower than how it works. In Claude Managed Agents (beta), a permission policy decides which tool calls may run, and policies reach three kinds of tools:

- the agent toolset, `agent_toolset_20260401`
- MCP toolsets, declared as `mcp_toolset` entries
- custom tools, which your application executes

Three policy types exist: `auto` lets the server allow a call, deny it, or ask you; `always_ask` holds each call for your approval; `always_allow` runs calls without a check. One part is on you: since your application runs custom tools itself, it should check each call's outcome before running it. Some behavior differs on Amazon Bedrock.